Elif keeps her Linux home configuration in a Git repository, and one tracked file sits inside `~/.aws`. She asks Claude Code to tidy her shell settings and commit. Before committing, Claude's `git` output lists that file as deleted, although it is still on disk.

Claude Code's Bash sandboxing runs Claude's shell commands in a sandbox that hides certain folders by default, including credential folders such as `~/.aws`. On Linux and WSL2, when a repository tracks files in a hidden folder, sandboxed `git` shows those files as deleted. The report can do real damage to the repository's history, because `git commit -a` can commit the deletion.

Knowing this, Elif tells Claude not to run `git commit -a` in this repository and makes the commit from her own terminal, outside the sandbox.